# Tool Use with Claude on Amazon Bedrock: Reaching Past the Training Data

Everything Claude knows by default comes from the information it was trained on. This limit matters whenever a question depends on the present moment. Today's weather and recent news are two plain cases: with no help from outside, Claude cannot supply either one.

Tools remove that limitation. A tool lets Claude get at information from the outside world by forming a bridge between Claude and an external data source. The practice of connecting Claude to such sources is called tool use.

Tool use is not a single question followed by a single answer. It is an exchange of several messages that travel back and forth between the developer's server and Claude. The Claude Academy course on Claude with Amazon Bedrock divides it into four steps:

1. **Initial request**, which goes from the server to Claude.
2. **Tool request**, in which Claude asks the server for data.
3. **Data retrieval**, which happens on the server.
4. **Final response**, in which Claude answers the question.

The third step shows how the work is divided. In this flow the developer's server is the party that runs code to fetch whatever Claude asked for. Once the server has the information, it sends it back to Claude. Claude decides what outside data a question calls for, and the server does the fetching.

An application that uses tools with Claude therefore has to keep participating after it sends the first message. It receives Claude's request for data, executes its own retrieval code, and returns what it found before the user gets an answer.